**Q: Building a dashboard for Claude Messages API calls. Should `max_tokens` and `refusal` go in the same failure bucket as 429s and 500s?**

Track them separately, because they describe different outcomes. A `stop_reason` such as `max_tokens` sits in the body of a successful response. That response contains a message, and the field tells you why generation stopped normally. Even `refusal`, where Claude declined to respond, arrives from safety classifiers as an ordinary HTTP 200. An error is a request that failed in processing: the HTTP status code is 4xx or 5xx, and the response carries error details. So a 429 (rate limit exceeded) or a 500 (server error) belongs under failed requests, while stop reasons describe requests that succeeded.